`skills-2025-10-02` is the beta of the Claude API's Skills API, which is now out of beta and needs no beta header. Migrating away is optional and has four steps:

1. Stop sending the `anthropic-beta: skills-2025-10-02` header.
2. Rename the changed fields, such as `display_title` to `display_name`.
3. Store version IDs where epoch-microsecond versions were stored.
4. Review delete calls, because deleting a Skill now deletes all of its versions too.

Requests that still send the header keep working and keep returning the beta response shapes.